**Handing the agent loop to Anthropic**

Not every developer on the Claude Platform has to run the act, observe and decide cycle themselves. The work can be handed off: Anthropic runs the loop for a sandboxed agent and sends its reports as an event stream. The developer's code then consumes those events instead of driving the loop. An agent run in this way is called a managed agent.